Protected health information (PHI) has to stay out of one kind of Claude workspace even when the organization holds a Business Associate Agreement (BAA). The BAA does not extend to it, and the service lacks HIPAA eligibility. The workspaces in question are those that use Enterprise Frontier Safeguards (EFS), the beta offering from Anthropic that provides Zero Data Retention with customer-owned storage.